An orchard cooperative runs the same harvest-report agent in two ways: by day with a clerk at the screen, and on a timer with the office empty. Its Ruby code only prints messages, and some runs sit waiting indefinitely.

The agent uses the `auto` permission policy of Claude Managed Agents, under which a tool call can pause for approval. The code streaming the session's events has to answer. A paused call shows `evaluated_permission == :ask`, and the reply is a `user.tool_confirmation` event, sent from inside `stream.each`:

```ruby
if event.evaluated_permission == :ask
  client.beta.sessions.events.send_(
    session.id,
    events: [{
      type: "user.tool_confirmation",
      tool_use_id: event.id,
      result: approve(event) ? "allow" : "deny"
    }]
  )
end
```

This check applies to `:"agent.tool_use"` and `:"agent.mcp_tool_use"` events. The cooperative writes `approve` itself: it can ask the clerk by day, and it must yield `deny` on unattended runs. Answering `allow` to every paused call is never acceptable.